Human Design is a plugin listed in the Claude plugin marketplace, with its page at claude.com/marketplace/plugins/human-design. Its stated aim concerns how an interface comes across to the people who see it: the listing describes "Interfaces that look made by a person for the product, not generated." The page offers an "Add to Claude" link and shows what the plugin contains under the heading "What's included."